**Q: I figured Google Cloud Storage would need its own endpoint, so I stubbed out a second C# client method for EFS customer buckets. Necessary?**

One method covers both clouds. Registering a customer's Enterprise Frontier Safeguards (EFS) bucket is the same Admin API request, `POST /v1/organizations/external_storage`, for Amazon S3 and Google Cloud Storage. What changes is `provider_config`: send the `gcp` configuration where the S3 request has the `aws` one. In C# that field is `ProviderConfig`, the same spelling as Go, while Java and PHP use `providerConfig`. The customer's user profile ID goes in either request.